**Tools in the PointOne connector for Claude**

The PointOne connector, which gives Claude access to a signed-in user's workspace on the PointOne timekeeping and billing-compliance platform for law firms, provides 16 tools. In alphabetical order they are `create_time_entries`, `delete_time_entry`, `get_active_timer`, `get_compliance_results`, `get_time_summary`, `get_user_info`, `list_codes`, `list_compliance_results`, `list_time_entries`, `list_timekeepers`, `release_time_entries`, `search_clients_matters`, `search_rules`, `start_timer`, `stop_timer`, and `update_time_entry`.